**Web search is just on out of the box in self-hosted Claude Managed Agents, isn't it? Our agents have relied on it since 0.14.0 and I wasn't planning to touch it for the upgrade.**

Plan to touch it. In releases after 0.14.0, web tools are off by default, so you must turn on web tools if your agents use `web_search` or `web_fetch`.

Skipping this fails in two different ways. An agent that names either tool and leaves that tool on can't start sessions, which you'll notice quickly. Other agents keep starting sessions but lose the tools, and no error tells you so. The second case is easy to miss, so check every agent that depends on searching or fetching pages.